Among the Zoom Phone SMS Campaign endpoints, exactly one is listed with an OAuth scope that has no `:admin` or `:master` ending. That scope is `phone:read:sms_campaign_number_opt_status`, and it sits alongside `phone:read:sms_campaign_number_opt_status:admin` and `phone:read:sms_campaign_number_opt_status:master`. The other endpoints in the group carry only the two suffixed variants. In `granular-scopes.md`, the OAuth reference of the Zoom plugin in anthropics/knowledge-work-plugins, the endpoint with this extra scope is "List user's opt statuses of phone numbers".